`kind: "binary"` and `kind: "float"` are two of the three types a `Metric`, a grading criterion in a hillclimb/v2 `state.json`, can have. A binary metric is displayed as % (n/N), and its `scale`, the upper bound of the raw score range, defaults to 1. A float metric is displayed as mean±sd, and its `scale` defaults to 10.

```json
[
  { "id": "passed", "kind": "binary" },
  { "id": "clarity", "kind": "float" }
]
```